**Q: I swapped a plugin's MCP server for our own managed entry with OAuth. What do I tell staff to click in Claude Desktop on 3P, and do they have to log in separately for Code like before?**

One sign-in is enough now. For a plugin's own OAuth server, Claude Desktop on 3P (third-party) has each user sign in once for **Code** and once for the rest of the app. After you replace that server with a `managedMcpServers` entry that uses `oauth`, each user does this:

1. Open **Plugins**.
2. Find your entry's name under **From your organization** and click **Add** next to it.
3. Sign in once.

That single sign-in covers tasks, chats, and Code sessions.